**Q: We need to swap a service credential and block a domain for Claude in Slack. Is that scriptable, and where do those things even live?**

They live in a Claude Tag Bundle, which is a named set of access to your tools, and yes, you can script both edits. The Claude Tag API (beta, for Claude Enterprise organizations) changes five parts of a Bundle:

- service credentials
- allowed or blocked domains
- GitHub repositories
- loaded plugins
- instructions

Attachment goes through the same API. A Bundle can be attached to an entire Slack workspace or to one channel, depending on how widely Claude should have that access. Because these are changes, your Enterprise Admin API key needs `write:claude_tag` along with `read:claude_tag`.